Lucía's bike-shop support agent runs on containers that spin down when idle. When a customer writes again, she pastes old messages into the prompt by hand.

The Claude Agent SDK's hybrid session pattern replaces that: resume the session by ID with a shared store attached. She looks up the session ID from her database by user. The `SessionStore`, which mirrors transcripts to durable storage, can be an object store, key-value store, database, or her own adapter.

TypeScript:

```typescript
for await (const message of query({
  prompt: userInput,
  options: { resume: sessionId, sessionStore },
})) {
  // ...
}
```

Python:

```python
async for message in query(
    prompt=user_input,
    options=ClaudeAgentOptions(
        resume=session_id,
        session_store=session_store,
    ),
):
    ...
```

The Python loop belongs inside an async function. Both versions pass the session ID and the store together, because a container shut down without a store loses its transcript.